**Planning a rename in a session already under way**

A circuit board design assistant added a custom `wait` tool through a `tool_addition` block an hour ago, displacing the wait tool that its slow autorouting calls need. The engineer wants to know what renaming it will disturb before touching the session.

That block lives in a `system` message, so the fix edits one. Because the message has already been sent to the Messages API, the edit invalidates the prompt cache from that point onward, and thinking blocks that come later may fail the prefix check. Two more steps can apply. If a `tool_removal` block also withdrew the wait tool, add it back with a `tool_addition` block that references `wait`. And if the session runs on a message thread, replay the edited conversation in a new create request.